**Q: Can Terraform tell me who made a given Anthropic memory store on Bedrock? We have people, roles and IAM users all creating things.**

Look at the read-only `created_by` attribute of `anthropic_beta_bedrock_memory_store` in the Anthropic Terraform provider. It records the caller that created the store, and it is null when no creator was recorded.

It has four nested actor types:

- `iam_user_actor` holds `arn` and `iam_user_id`, the IAM user's ARN and unique ID.
- `person_actor` holds `issuer`, the person's identity provider, and `subject`, the person's subject at that provider.
- `role_actor` holds `arn` and `role_id`, the IAM role's ARN and unique ID.
- `root_user_actor` holds `arn`, the root user's ARN.